One key name is used at two depths when the Claude Managed Agents server evaluates a tool call under the `auto` permission policy. At the top of the event, `evaluated_permission` is a plain string such as `"deny"`. Inside `evaluation`, the same key holds an object, and that object's `type` always matches the string. The extra information is the `reason_code` supplied for `ask` and `deny` outcomes, so code that needs the reason for a pause or a denial reads `evaluation.evaluated_permission`.